`decidePolicyForNavigationAction` is where a Zoom Virtual Agent iOS integration should branch explicitly when a URL opens unexpectedly. The recommendation comes from the virtual-agent iOS troubleshooting guide in the Zoom plugin, a partner-built Claude plugin for planning, building and debugging Zoom integrations that is kept in Anthropic's knowledge-work-plugins repository. Alongside the explicit branching, the guide tells developers to handle the `_blank` and `window.open` paths as separate cases.